Lovable is a software creation platform for building full-stack apps and websites through conversation. As its Claude Marketplace listing describes the process, the user says what they want to make, and Lovable creates it and then iterates on it with them. The listing casts Lovable in the role of the user's "technical partner" throughout this back-and-forth.